**`ccr_agent_proxy_credential_` events**

Four Activity Feed events describe the credentials of a Claude Tag Bundle:

| Event | Recorded when |
| --- | --- |
| `ccr_agent_proxy_credential_created` | A credential is added |
| `ccr_agent_proxy_credential_updated` | Its name, hosts, or `auth` change |
| `ccr_agent_proxy_credential_rotated` | Its secret is replaced outside the API |
| `ccr_agent_proxy_credential_deleted` | It is deleted |

The API meant in the third row is the Claude Tag API, which is in beta and available to Claude Enterprise organizations only.